**Web fetch in Cowork scheduled tasks**

Web fetch in Cowork scheduled tasks was narrowed in Claude Desktop v4.29.0 (2026-10-27). Outside the Auto and Skip all approvals modes, it needs a URL that is named in the task's instructions, found by search, or found by an earlier fetch. Third-party deployments were not included in the change.